The Bio Research plugin for Claude includes analysis workflows for single-cell data. One runs automated quality control on single-cell RNA-seq (RNA sequencing) data. Another uses scvi-tools for two tasks: batch correction and cell type annotation. The plugin's marketplace listing groups both among what it calls "deep analysis workflows," alongside its nf-core pipelines for sequencing data.